Setting Verity up in a project involves a choice about the Standard: use the team's, or write project rules from a repo profile. That choice and sign-in are the setup questions, and they are asked within the session. Asking them, signing in and running the install are all handled by `init`, a component of the Verity by Codacy plugin in the Claude marketplace.